An immunology postdoc has downloaded an annotated atlas and wants to train a model on it to label his own cells. He asks which expression values to use and how many genes to keep.

The scvi-tools skill in the bio-research plugin of Anthropic's knowledge-work-plugins repository covers this as the first step of training scANVI on a reference for label transfer. Raw counts go into a layer named `counts`, taken from `adata_ref.raw.X` if present and otherwise from `adata_ref.X`. The 3000 top highly variable genes are then selected with the `seurat_v3` flavor, using the `batch` column only when it exists, and the atlas is subset to those genes.

```python
import scanpy as sc

adata_ref = sc.read_h5ad("reference_atlas.h5ad")
adata_ref.layers["counts"] = adata_ref.raw.X.copy() if adata_ref.raw else adata_ref.X.copy()

sc.pp.highly_variable_genes(
    adata_ref,
    n_top_genes=3000,
    flavor="seurat_v3",
    batch_key="batch" if "batch" in adata_ref.obs else None,
    layer="counts"
)
adata_ref = adata_ref[:, adata_ref.var["highly_variable"]].copy()
```